`SESSION_DURATION_HOURS` is the maximum length of an agent session in Anthropic's archived Long-Horizon Coding Agent Demo, and its default is `7.0`. Two related timing variables govern periodic work during the session. `PUSH_INTERVAL_SECONDS` sets how often commits are pushed, and `SCREENSHOT_INTERVAL_SECONDS` sets how often screenshots are captured; each defaults to `300`. Like the demo's other variables, they are set in the `Makefile` or the environment and can be overridden on the make command line.